**When images pile up in a Claude API conversation**

A long exchange that gathers one large image after another, such as an agent loop returning magnified crops of a chart, moves closer to the Claude API's 32 MB request size limit as history grows. Returning crops as JPEG instead of PNG is how the Claude Cookbook zoom tool eases this. For conversations holding many large images, the feature that holds payload size down at any history length is the Files API.